# `input_transformations` lists dropped thinking blocks

`input_transformations` is an array in the Claude API response that lists each thinking block the API dropped. Drops happen when a request to a preserved-thinking model, such as `claude-opus-5-6`, sets `thinking.block_binding.prefix_mismatch_behavior` to `"drop_block"` and sends the beta header `thinking-binding-controls-2026-08-01`. Thinking blocks made invalid by a change to the content before them are discarded, and the request succeeds where it had been failing with the 400 "bound to a different conversation" error.